**An unreadable export still gets a row**

If a data source cannot be read, a Claude for Manufacturing page does not drop it from view. It is shown as a table row carrying a status. Sources that are missing or out of date move to the top of the list and are marked with a small colored label in the `--critical` or `--warn` color, for example:

```html
<span class="status status--critical">19 days stale</span>
```

These rules, along with a ban on rendering the table empty, come from the plugin's artifact style guide and govern its freshness banner.